At a commercial printer, the tool that drafts job quotes for staff is due to move to a model that requires data retention, which Anthropic calls a Covered Model. The developer's Claude Platform organization is for internal use, has Legacy zero data retention (Legacy ZDR) and has no HIPAA readiness turned on. Her Enterprise Frontier Safeguards (EFS, in beta) application returns **You're approved** with a **Set up organizations** button, and she assumes the move is dead.

It isn't. That status means the EFS terms aren't open to her company. The data retention exemption, which allows supported Covered Models under Legacy ZDR, doesn't depend on those terms. Where Legacy ZDR applies, she can still get it in the Finish setup step of the Verification Portal, Anthropic's application site. To pursue EFS itself, she clicks **Contact support**.